**How do I stop an outcome that's heading the wrong way without throwing away the session?**

Send a `user.interrupt` event. In Claude Managed Agents (beta), interrupting while an outcome (a task graded against your rubric) is active pauses that outcome, marks it `result: "interrupted"` and leaves the session `idle`. You can then send a new `user.define_outcome`, perhaps with a corrected rubric, or take a conversational turn with `user.message`.

The `interrupted` result is emitted even if the grader hadn't started evaluating. In that case `outcome_evaluation_start_id` on the `span.outcome_evaluation_end` event is an empty string, so check it before using it as a lookup key. An interrupt sent while the session is paused at its budget is the exception: it is accepted and ignored.